Users of a recipe assistant complain that replies feel slow to begin. Its developer, Priya, has wrapped `Date.now()` calls around her TypeScript Agent SDK loop but can't tell whether the wait comes before the response starts or while it streams.

The final result message, `SDKResultMessage`, reports two timings that separate these. `ttft_stream_ms` is the milliseconds until the first `message_start` stream event, when the response stream opens. `ttft_ms` is time to first token in milliseconds, measured when the first complete assistant message arrives. `ttft_stream_ms` is the lower figure, and the gap is time spent streaming the first message.

```typescript
function streamingTime(message: SDKResultMessage) {
  if (message.subtype !== "success") return;
  if (message.ttft_ms === undefined || message.ttft_stream_ms === undefined) return;
  return message.ttft_ms - message.ttft_stream_ms;
}
```

Both fields are optional and appear on the success arm only, so results with an error subtype give Priya neither.